While setting up a Python help-desk bot for a furniture retailer, a developer learns that the company reaches Claude through Microsoft. She has seen colleagues install the Claude library with a cloud name in square brackets and is hunting for the Microsoft equivalent to put in her requirements.

She doesn't need one. In the Anthropic Python SDK, Microsoft Foundry support is included in the base `anthropic` package, so the plain command is enough:

```bash
pip install anthropic
```

The bracketed names she remembers are pip extras, optional add-ons that other platforms use. Amazon Bedrock support, for example, comes from `pip install "anthropic[bedrock]"`, and Claude Platform on AWS support from `pip install "anthropic[aws]"`. For Microsoft Foundry, listing `anthropic` alone gives the help-desk bot the integration.